The Code with Claude session "I built an entire music tech company with Claude" lists four things that the zero-employee company in Estonia is shipping, according to the session's description. The first is a gesture-to-MIDI app for macOS, meaning software that turns gestures into MIDI, the message format that electronic instruments use. The others are Eurorack modules (hardware units for the Eurorack modular synthesiser format), a remote synthesiser platform and a collaborative music machine.